**Switching models for one session only in Claude Code**

To try a different model without changing what new sessions start with, a Claude Code user presses `s` in the model picker. That key arrived in release 2.1.153 and took the place of the `d` action. An ordinary pick became the saved default for new sessions in that release, as it is in the IDE. A customized binding in keybindings.json must follow the change: `modelPicker:setAsDefault` has to be renamed `modelPicker:thisSessionOnly`. The command that opens this picker is `/model`.